A platform engineer named Tomás supports a team that uses Claude Code through Amazon Bedrock. Colleagues report that a response sometimes stops arriving partway through, and he assumed a timer that watches incoming bytes was already guarding those streams.

On Bedrock it is not. Claude Code's byte-level streaming idle watchdog, which closes a stalled connection, is off by default for Amazon Bedrock `vnd.amazon.eventstream` responses. Tomás turns it on by setting `CLAUDE_ENABLE_BYTE_WATCHDOG_BEDROCK` to `1`, here under the `env` key of `~/.claude/settings.json`:

```json
{
  "env": {
    "CLAUDE_ENABLE_BYTE_WATCHDOG_BEDROCK": "1",
    "CLAUDE_STREAM_IDLE_TIMEOUT_MS": "600000"
  }
}
```

The same switch also enables the first-byte deadline on Bedrock streaming requests, which limits how long Claude Code waits for the first byte of a response. The watchdog's timeout is configured in milliseconds with `CLAUDE_STREAM_IDLE_TIMEOUT_MS`; the example uses ten minutes.